TurboTax is the flagship product of Intuit, the global financial technology platform for consumers and small businesses. Each year it helps millions of Americans accurately prepare and file their taxes. It is also the product at the center of Anthropic's Intuit case study, which describes how Claude generates tax explanations for TurboTax customers.